**Where do I tell Claude Desktop about our own identity provider for Vertex, and which field is mandatory?**

Use `inferenceVertexWorkforceOidc` ("Workforce Identity IdP (OIDC)"), an object key in Claude Desktop on 3P since 1.10628.0. It describes your organization's OpenID Connect provider. Users sign in there, and the app exchanges their ID token at GCP STS.

Of its nine attributes, only `clientId` is marked required: the OAuth client ID of the desktop app registration at your provider, a public client using PKCE. Locate the provider with `issuer`, or with `authorizationUrl` and `tokenUrl`.

```json
{
  "clientId": "<client-id>",
  "issuer": "https://idp.example.com"
}
```

A bootstrap-delivered value needs user approval unless machine-scoped device management set that server's address; `trustBootstrapDelivery` overrides that default.